**Q: I'm setting up Claude Desktop against Claude Models on Google Cloud, the Anthropic-managed one. Can people simply sign in with their Google accounts?**

They can. Claude Desktop v19.28495.1 (2026-12-15) made the `interactive` value of the managed setting `inferenceCredentialKind` work with the provider `anthropicGoogleCloud`. In this pairing, `interactive` means Sign in with Google. The provider value `anthropicGoogleCloud` goes in `inferenceProvider` and stands for Claude Models on Google Cloud, Anthropic managed; v19.9903.0 had introduced it on 2026-12-10. Set `inferenceProvider` to `anthropicGoogleCloud` and `inferenceCredentialKind` to `interactive`. The notes for v19.28495.1 also covered 19.28495.0, which reached some computers first.